# Self-Check Quiz: Finding Your Way Around Claude Platform

Answer each item before reading the explanation below it.

**1. Your first Claude API request has just returned an answer. Which topic is recommended next?**
(a) comparing models (b) Messages API patterns (c) authentication options

*Answer: (b).* Every Claude integration relies on the Messages API patterns, so they come first. Models, features, client SDKs and authentication options follow once those basics feel comfortable.

**2. A colleague wants to see everything Claude can do. Another wants to choose between Claude models. Do they need the same overview?**

*Answer: No.* The first colleague needs the Features overview, which is for browsing all Claude capabilities. The second needs the Models overview, which is for comparing models by capability and cost.

**3. Fill in the blanks: the Models overview compares Claude models by ______ and ______.**

*Answer:* capability and cost, in either order.

**4. True or false: this line is required before any SDK program can reach the Claude API.**

```bash
export ANTHROPIC_API_KEY="sk-ant-..."
```

*Answer: False.* The line sets an API key for the current shell session, and the SDK and the `ant` CLI read that variable automatically. A key is only one option, however. App Attest, Workload Identity Federation and CLI sign-in with `ant auth login` are the other ways to authenticate.

**5. You ran `ant auth login`, but `ANTHROPIC_API_KEY` is still set in your shell. Are the sign-in credentials picked up automatically?**

*Answer: No.* The SDK and the CLI use the sign-in credentials automatically unless that variable is set.